Music students at a rural conservatory complain of choppy lessons, and the IT technician wants the school's Windows Zoom app to log connection trouble along with each lesson's setup details.

Three methods of `IMeetingServiceEvent`, the Zoom Meeting SDK's meeting event interface, supply this. The Virtual Method Implementation Guide in the partner-built Zoom plugin (Anthropic's knowledge-work-plugins repository) lists them:

```cpp
void onMeetingStatisticsWarningNotification(StatisticsWarningType type) override;
void onMeetingParameterNotification(const MeetingParameter* meeting_param) override;
void onUserNetworkStatusChanged(MeetingComponentType type, ConnectionQuality level, unsigned int userId, bool uplink) override;
```

The first reports statistics warnings such as network issues. The second delivers the meeting parameters right before the meeting starts. The third reports changes in a user's network quality. All three are cross-platform and required. The guide recommends basic logging for debugging, so the technician can see when callbacks fire:

```cpp
void MeetingServiceEventListener::onMeetingStatisticsWarningNotification(StatisticsWarningType type) {
    std::cout << "[MEETING] Statistics warning: " << static_cast<int>(type) << std::endl;
}
```